"Notify Anthropic" is the fourth and last step in the leak response for a research preview MCP tunnel in claude.ai under the "This is a beta tunnel" procedure. It follows key revocation, connector removal and archiving, and it consists of contacting your Anthropic account team. Add one request if the tunnel's page showed no banner: ask for access to MCP tunnels. Without that access, you can't set up a new tunnel.